**Q: What's the actual color math behind the YUV-to-RGB step in the Zoom Video SDK raw capture example?**

It is the ITU-R BT.601 conversion done in integer arithmetic. The example, part of the partner-built Zoom plugin in anthropics/knowledge-work-plugins, first offsets the inputs: C = Y − 16, D = U − 128 and E = V − 128. It then computes each channel with a multiply, an added 128 and a right shift by 8:

```cpp
int R = (298 * C + 409 * E + 128) >> 8;
int G = (298 * C - 100 * D - 208 * E + 128) >> 8;
int B = (298 * C + 516 * D + 128) >> 8;
```

Red uses C and E, blue uses C and D, and green uses all three. Each result is then clamped to [0, 255].